**Q: My agents run for a long time and their context keeps growing, which is getting annoying. Does the Code with Claude session on getting more out of the Claude Platform have anything for that? Which techniques does it go over?**

It names three. The Code with Claude session "Getting more out of Claude Platform" presents tool search, programmatic tool calling and compaction as ways to keep context lean for long-running agents. Managing context is one of the session's three stated goals, next to cutting cost and boosting intelligence. Anthropic's description says that attendees learn these three techniques through live demos, in the same session that demonstrates prompt caching and the advisor strategy.